IAM Identity Center sign-in, when used with the Claude Platform on AWS provider in Claude Desktop on third-party (3P), adds destinations that the browser must be able to reach. One is your AWS access portal, such as `*.awsapps.com`. The other is your external identity provider, which matters only if IAM Identity Center uses one. Allow them on the perimeter firewall in addition to the provider's inference, STS, and SSO hosts.